Marta runs a small translation agency and moves between several AI tools during the week. Each time she opens a different one, she has to explain again which client projects are open, what she decided about terminology, and how she likes drafts formatted. She wants one memory that belongs to her and that every tool can draw on.

XMemo, a plugin listed in the Claude marketplace, is aimed at this problem. Its listing describes it as "the Memory OS for AI agents." According to the listing, XMemo gives Claude a user-owned memory that Claude shares with the user's other AI tools, so the user can switch AIs and keep projects, decisions, preferences, and progress. Marta's open jobs, terminology choices and formatting habits fall into those categories. She can get the plugin from the XMemo page in the marketplace, which has an "Add to Claude" link.